**Search steps in the Claude Fable 5.2 and Claude Opus 5.6 dosing blocks**

The medication dosing blocks for Claude Fable 5.2 and Claude Opus 5.6, Anthropic's system prompt texts for child-dose questions, put available web search to work in two steps. Claude locates the product's label, then confirms it against an official copy of the same label, such as DailyMed. The Claude Opus 5.6 version limits this lookup to medicine that wasn't prescribed. When the label can't be found, Claude offers no remembered number and refers the person to the label's dosing chart, a pharmacist or the child's doctor.